The spinner in a museum's exhibit-label editor never goes away if the app lost its connection just as the Claude agent finished. It comes back online and listens for a "finished" signal that was sent while it was away.

With Claude Managed Agents (beta, C# SDK), a new stream delivers only later events, so a reconnecting client has to work out whether anything is left to wait for. After opening the stream, it reads `(await client.Beta.Sessions.Retrieve(session.ID)).Status` and the history from `(await client.Beta.Sessions.Events.List(session.ID)).Paginate()`. It stops in either of two cases:

- The session is `terminated`.
- The newest status event is an idle whose stop reason isn't `requires_action`, and no `user.message` or `user.define_outcome` event comes after it.

In both cases the stream would send nothing to end the loop. An idle with `requires_action`, or an idle followed by one of those user events, means that the client carries on.